Restrictions in `/claude-api latency-optimize` are gathered a single time, through one `AskUserQuestion` call placed after the findings in the first reply. The call is multiple choice and holds up to four questions, used with their fixed wording and options. In every question, the first option carries the label "(Default)". Questions that the request already answers, or that the code settles beyond doubt, are left out. Where the tool isn't available, the workflow states the defaults and carries on.